Samuel, a systems administrator at a court system, needs to replace the secret that his directory uses to sync accounts with Claude for Government. His plan is to kill the old secret on a Saturday night and rush the new one in before anyone notices a gap.

No gap is needed, because Claude for Government lets more than one SCIM token be active at a time. SCIM is the protocol his identity provider uses to push users and groups. The rotation goes in this order:

1. Generate a new token with **Generate token**, copying it right away since the full value appears only once.
2. Update the identity provider to use it.
3. Confirm that a sync succeeds.
4. Revoke the old token.

Revocation comes last because revoking a token takes effect immediately.